# Debugging diary: a streamed `get_weather` call that kept failing

An illustrative diary from a developer streaming tool calls from Claude Sonnet 5.6 through the Claude Messages API. The tool, `get_weather`, requires a `location` string.

**Entry 1.** My JSON parser threw on the first delta of the `tool_use` block. The event was:

```json
{"type": "content_block_delta","index": 1,"delta": {"type": "input_json_delta","partial_json": "{\"location\": \"San Fra"}}
```

The mistake was mine. Tool input doesn't stream as a finished object. Deltas of type `input_json_delta` carry partial JSON strings, so `partial_json` is a fragment that isn't valid JSON alone. I now join the fragments and parse them after the block closes.

**Entry 2.** One response was cut off in the middle of tool use with the `max_tokens` stop reason. The remedy for this case is to retry the request with a higher `max_tokens` value, so I added that branch.

**Entry 3.** A complete call arrived without `location`. My code used to crash here. It now answers with a `tool_result` that names the problem and sets `"is_error": true`, which lets Claude Sonnet 5.6 try the call again with corrections:

```json
{
  "type": "tool_result",
  "tool_use_id": "toolu_01A09q90qw90lq917835lq9",
  "content": "Missing required parameter: location",
  "is_error": true
}
```

**Entry 4.** An invalid call usually means Claude lacked enough information to use the tool, so I went after the cause. I wrote fuller `description` values in the tool definition, which is the recommended step during development. I also enabled strict tool use by adding `"strict": true` to the definition, so that each completed call matches the tool's `input_schema`.